**Reading the person's choice from Claude's authorization request**

To find out whether someone adding a connector wants to sign in with Claude (beta), the developer's authorization server inspects the incoming request for one parameter:

```text
https://auth.example.com/authorize?response_type=code&client_id=CLAUDE_CLIENT_ID&...&idp_hint=claude
```

`CLAUDE_CLIENT_ID` stands for the client ID that the server uses for Claude. A request like this one asks the server to skip its login form and sign the person in with Claude, because they picked **Continue with Claude** in Claude's dialog box. Had they picked **Use a different login**, the parameter would be missing. That parameter is `idp_hint=claude`.